**Q: Where does Claude Code keep my API key and tokens? I switch between a Mac, a Linux box and a Windows laptop.**

The location depends on the operating system. On your Mac, Claude Code stores API keys and tokens in the macOS Keychain when it's available. On Linux, they're stored in a file with mode `0600`, which gives read and write access to the file's owner only. On Windows, they're kept in a file that inherits the access controls of your user profile directory, so whoever can access that directory under its permissions determines who can reach the file. Of your three machines, only the Mac uses a keychain; the other two rely on file permissions.